**Q: Comparing Claude models, I see a "default effort" spec. What is it, and what if a model has nothing listed?**

A: It is the value the effort parameter takes by default on the Claude API. Effort is the setting that steers adaptive thinking, the mode in which the model decides how much to think. For example, Claude Opus 5.6, Claude Sonnet 5.6 and Claude Haiku 5.5 default to `medium`, while Claude Fable 5.2 defaults to `high`.

A blank entry does not stand for some unnamed default. When a Claude model has no default effort value, that model doesn't support the effort parameter at all.